A background task's output file can be missing once a session is over in an app built on the Claude Agent SDK for TypeScript. From version 0.3.354, a normal exit of the Claude Code process deletes the task's `output_file` in sessions that run with `persistSession: false`. The fix is a matter of timing: the app reads the file while the session is still running and does not wait until it has ended.